A change to the extra sign-in redirect referrer hosts in a Claude Desktop deployment configuration is not reported by the `claude_desktop_deployment_configuration_updated` activity of the Compliance API (`GET /v1/compliance/activities`). A change to the workspace egress allowlist is reported, and the place to look for it is `local_execution_settings_changed`. Both settings are lists of hosts rather than URLs, so neither counts as an endpoint entry or appears in the activity's `endpoint_changes` array.